The finance partner for a software division asks two things at month end: how much has Claude Code cost overall, and which model accounts for most of it? The team's Claude Code metrics already flow into Prometheus.

Two PromQL queries (PromQL is Prometheus's query language) from Kashyap Coimbatore Murali's Claude Code ROI guide answer this. `sum(claude_code_cost_usage_USD_total)` gives the total across all sessions, and adding `by (model)` breaks it down per model. The guide shows them with sample results:

```promql
# Total cost across all sessions
sum(claude_code_cost_usage_USD_total)
{} 0.43

# Cost by model type
sum(claude_code_cost_usage_USD_total) by (model)
{model="claude-opus-4-20250514"} 0.429
{model="claude-3-5-haiku-20241022"} 0.0006
```

In the guide's sample, nearly all of the $0.43 came from `claude-opus-4-20250514`. The finance partner's figures will come from the team's own data.